**Q: I'm new to the Small Business plugin. I assumed "Open assumptions" in a proposal review was just a list of things Claude guessed at. Is that all it is?**

It is more than a list. The output template for the proposal-builder skill in Anthropic's Small Business plugin pairs each assumption with its consequence if it turns out wrong, expressed in dollars:

```
- <assumption> — <what happens if it's wrong, in dollars>
```

The template's made-up example shows the pattern on a rooftop-unit job: "Roof access by existing ladder. If a crane is needed, add USD 1,800." The business owner reading the review sees both what the price takes for granted and how much money depends on it.